AWS Lambda and Amazon DynamoDB each have a defined job in the real-time fraud monitoring architecture laid out in Anthropic's financial services guide to building autonomous AI agents. Lambda triggers Claude's analysis on high-risk transactions. DynamoDB maintains real-time fraud scores. According to the guide, this arrangement enables instant decisions that balance security with customer experience.